Letting people work with AI through natural dialogue instead of rigid commands is the job of a conversational interface, and one forecast for 2026 treats such interfaces as the key to enterprise AI. On that view, they are what will let agents take on complex workflows and team collaboration at scale and so become essential tools for businesses during the year. The prediction is Accenture's, published in Anthropic's 2026 State of AI Agents report.